Doppel's self-healing loop is a system that learns from real-world email threats, with Claude diagnosing missed detections and proposing changes. According to Anthropic's Doppel case study, the loop lets a detection fix be created and tested within hours, where the same work once took days, weeks or months. Those fixes reach production in daily releases. Doppel is a platform that stops phishing and other social engineering attacks.